Guests at a hotel chain chat with a virtual concierge powered by Claude. When a front-desk manager asks about one particular exchange, the C# developer has only timestamps to search by and would like every log line to carry an identifier for the API call behind it.

The Claude API call has a request id, and the Anthropic C# SDK exposes it as the `RequestID` property of the raw HTTP response. That response is what `client.WithRawResponse.Messages.Create(...)` returns, so the concierge inserts `WithRawResponse` after the client and logs the property. `Deserialize()` then supplies the regular `Message` for the guest's reply.

```csharp
using var response = await client.WithRawResponse.Messages.Create(new MessageCreateParams
{
    Model = "claude-opus-5-6",
    MaxTokens = 1024,
    Messages = [new UserMessageParam { Content = "Suggest a rainy-day activity for two kids." }],
});

Console.WriteLine(response.RequestID);

Message message = await response.Deserialize();
```

The message's own identifier is read from the deserialized object as `message.ID`.